The verification procedure for the Access Transparency transparency log (beta, Compliance API) has eight steps in a fixed order, built around checkpoints, the log's signed commitments to its entries:

1. Fetch and filter the verifier key set.
2. Establish the latest checkpoint.
3. Check its origin line.
4. Verify its signatures.
5. Prove append-only.
6. Prove each event is included.
7. Re-check previously seen events.
8. Save.

What step 8 stores, the verified checkpoint plus a record of every verified event, is your evidence and the place the next run begins.